A lecturer named Tomás prepares one shared coding environment for a university course. He wants students to have Anthropic's coding assistant in the terminal, but he isn't sure how the JavaScript runtime it depends on should get into the container.

Anthropic's claude-code devcontainer feature, which installs the Claude Code CLI, needs Node.js and npm, and Tomás has three ways to supply them:

1. He can start from a base container image that includes Node.js.
2. He can add the Node.js feature, `ghcr.io/devcontainers/features/node:1`, to devcontainer.json, the container's configuration file.
3. He can let the claude-code feature attempt to install Node.js automatically, which is a best-effort step.

Any one of the three meets the requirement. For most setups, the feature's notes in the repository anthropics/devcontainer-features recommend the second route, with the Node.js feature listed explicitly beside the Claude Code feature.